**Q: I cloned anthropics/single-agent-loop-kit and spotted ANSWER-KEY.md in the support-desk example. Should I read it first to get oriented?**

No, save it for later. `examples/support-desk/ANSWER-KEY.md` opens with the instruction "Read this after you have run the audit, not before." The support-desk example is a multi-agent system for Tamberwick Home, a made-up company, and it consists of a router plus six subagents. Each subagent was built with a known right answer, a planted verdict on what should happen to it, and the key lists those verdicts with the evidence planted for them. Its purpose is to let you check that your audit of the system lands where it should. For instructions on running the kit on the example, use `RUNBOOK.md`.